Zoom's API reference for the Unreal Meeting SDK wrapper records where the wrapper departs from the base Meeting SDK. As described by the Unreal Reference Map in the Zoom plugin of Anthropic's knowledge-work-plugins repository, the reference notes wrapper modifications and new methods relative to base Meeting SDK behavior. For base semantics that the wrapper leaves unchanged, it directs developers to the Windows SDK reference.